A freelance web developer named Tomás once relied on a single scheduled monitor. It broke, stayed silent, and he mistook the silence for good news. Now he asks of any daily check: what notices when the checker itself fails?

The GitHub CLI Health Check plugin, listed in the Claude marketplace, answers by testing `gh`, the GitHub command-line tool, along two separate paths:

- As a Claude Code cloud Routine, which has native `gh` access.
- As a Cowork scheduled task that goes through Desktop Commander and uses the `gh` on the Mac host.

According to the plugin's listing, the duplication is deliberate. The paths are "redundant on purpose so either path catches a failure in the other." If the cloud Routine fails, the Cowork task is there to catch it, and the Routine does the same for the Cowork task.